**Worked example: one marketing engagement with the Proposal & eSign Proposals plugin**

Suppose an agency is pitching a client a program that combines SEO and email. This example matches each stage of the paperwork to a component of Proposal & eSign Proposals, the Claude marketplace plugin made by Automations.app, using the descriptions in the plugin's listing. The order of the stages is illustrative.

**Stage 1: the proposal.** The agency's services fall under `marketing-proposals`, which writes marketing proposals for paid ads, SEO, CRO, social, PR, email, copywriting and content programs. Both SEO and email are on that list.

**Stage 2: the numbers.** The proposal needs prices and a choice of options for the client. The component for this is `pricing-and-proposal-options`, which builds quote tables, commercial options, milestone invoices and assumptions for proposals.

**Stage 3: the contract draft.** Once the client has confirmed the terms, `contracts-and-client-documents` applies. Its starting material is confirmed proposal terms, and its output is a draft, whether for a contract, a client document, a renewal, a handoff or a change. Here the agency wants a contract draft.

**Stage 4: signing.** The `esign-proposals-and-documents` component prepares proposals, contracts and documents for e-sign, meaning electronic signature. It plans signer order and signature fields, so the agency can settle who signs first and where each person signs. After signing, the same component reviews signed PDF evidence. Its listed tasks also include identifying eIDAS questions.

If the client later renews or changes the engagement, the agency can return to `contracts-and-client-documents`, since renewals and changes are among the drafts that it produces.